An organization's own encryption key protects the written comment on a Security posture attestation in claude.ai, while details like the Completed, Accepted risk, or Failed value fall outside that key. Those details are the attestation's fields, and they are stored without being encrypted by the organization's key. This split is how customer-managed encryption keys (CMEK) apply to attestations.